A routing system can ask Claude for a response with just two parts, a single sentence that summarizes the ticket and then a label:

```text
<summary>The user seeks information in order to leave positive feedback.</summary>
<intent>Support, Feedback, Complaint</intent>
```

The ticket classification prompt requests this shape. It includes the customer's request text, names the `<summary>` and `<intent>` tags, and closes by repeating that the summary precedes the intent and that nothing else should be returned.